To guess when a background listing has finished, a library-catalog tool waits a few seconds after the last result and assumes that nothing else is coming. It lists Claude message batches (groups of requests submitted for batch processing) with the Anthropic Java SDK's asynchronous client, and a failure halfway looks the same as success.

Subscribing with an `AsyncStreamResponse.Handler` removes the guess. Its `onNext` method gets each item. Its `onComplete` method gets an `Optional<Throwable>` that is present when pagination failed and empty when no items remain.

```java
CompletableFuture<BatchListPageAsync> pageFuture =
    client.async().messages().batches().list();

pageFuture.thenAccept(page -> page.autoPager().subscribe(new AsyncStreamResponse.Handler<>() {
    @Override
    public void onNext(MessageBatch batch) {
        System.out.println(batch);
    }

    @Override
    public void onComplete(Optional<Throwable> error) {
        if (error.isPresent()) {
            throw new RuntimeException(error.get());
        } else {
            System.out.println("Listing finished");
        }
    }
}));
```

`AsyncStreamResponse` is imported from `com.anthropic.core.http`.